The `anthropic` package is Anthropic's Python SDK, the library through which Python programs call the Claude API. Its name is the same at the command line and in code. Pip installs it:

```bash
pip install anthropic
```

A module then loads it with a plain import, which makes the client class `anthropic.Anthropic` available:

```python
import anthropic

client = anthropic.Anthropic()
```